**Strict tool use shapes input but adds no facts**

Strict tool use (`strict: true` on a Messages API tool) controls the shape of the input Claude writes. It can't supply a fact that the request never gave. A nullable field, one whose schema allows null, gives Claude a valid answer for that case. In a Claude Academy demo recorded in September 2026 on Claude Haiku 4.5 (`claude-haiku-4-5`), 28 of 100 requests never mentioned a license, and all 28 calls returned null for the license number. Newer models may behave differently.

```python
pe_license_number: str | None = Field(pattern=r"^PE-\d{5}$")
```